Timezone mismatches, according to the `/validate-data` skill in the data plugin of Anthropic's knowledge-work-plugins repository, occur when different data sources use different timezones and so become misaligned. Examples are event timestamps in UTC alongside user-facing dates in local time, and daily rollups that use different cutoff times. The skill advises standardizing all timestamps to a single timezone before analysis, with UTC recommended, and documenting which timezone was used.